After a vendor upgrade over the weekend, a data analyst at a parts plant sees a report come back empty on Monday. No error appeared anywhere, so she doubts the upgrade is to blame.

This matches the tier 4 entry in the failure table of the custom-connector skill, part of the Claude for Manufacturing plugin, which lists how each numbered tier of connector breaks. Tier 4 fails through schema drift: a vendor upgrade changes the underlying table with no error, and the view returns the wrong thing or nothing. The missing error message is part of the pattern, and wrong data is as possible an outcome as an empty result. The skill has Claude state this failure mode before handing over a tier 4 connector.